A university lab technician has an older Linux workstation with Python 3.9 and wants to follow along as he builds a chatbot that calls outside tools. He should check the machine before writing any code. The Python version of the Model Context Protocol (MCP) "Build an MCP client" tutorial, docs version 2026-07-28, runs on a macOS, Windows, or Linux computer, so his operating system is fine. His interpreter is too old, however, since the tutorial needs Python 3.11 or higher. He also needs the latest version of `uv`, the tool the tutorial uses to create the project and install packages. Finally, the Python MCP SDK must be version 2.4.0 or higher; an earlier release of the SDK does not meet the requirement.